Between 8 and 12 risks, sorted into 4 categories and covered in 50-100 words apiece, are what an equity research report needs when it is assembled with Anthropic's initiating-coverage skill (financial-services repository, equity-research plugin). The full treatment comes to 600-900 words and draws on the Task 1 research document, the skill's earlier company research step. Task 5, the Report Assembly stage, calls this part of the report the Risk Assessment.